Many prompts sent to the Claude Messages API consist of one stable stretch of instructions and examples followed by a new question. For these, marking only the end of the stable stretch with `cache_control` usually does the job, even though as many as 4 breakpoints are permitted. The reason is that the system looks on its own for the longest prefix a previous request stored, stepping back through up to 20 positions from the marker. This behavior of Claude prompt caching is called automatic prefix checking.